**What developers take over when Claude Code moves to the Enterprise Admin Console**

The Enterprise Admin Console can administer Claude Code in the terminal and in VS Code. A developer signs in to the organization from Claude Code, which then applies the console's settings and sends model requests to the provider or gateway on the console's **Connection** page. This lets an organization stop deploying `managed-settings.json`, but three kinds of setting pass to the developer because the console can't set them.

The first is network plumbing. Proxy and certificate variables, `HTTPS_PROXY` and `NODE_EXTRA_CA_CERTS`, become the developer's job, and they go in the developer's shell or own settings file.

The second is cloud credentials in `env`. Each developer needs their own, with two exceptions: the developer signs in to an Amazon Bedrock proxy through the organization's identity provider, or Claude Code signs the developer in with in-app Google, Workforce Identity, or Entra ID sign-in. The **Connection** page can name an AWS profile, a credentials file, or a helper script, but whatever it names must already exist on the computer.

The third is added directories and `claudeMdExcludes`. The developer's own settings decide these, and keeping managed settings on the computer doesn't change that.

Timing matters for this handover. An admin removes the `managed-settings.json` file and any drop-in files, the MDM profile, or the registry policy for Claude Code, beginning with the pilot developers' computers, and leaves the Claude Desktop configuration profile where it is. From that moment until the developer signs in, neither the old file nor the console settings apply on that computer, so the sign-in instructions should go out straight away. That message is also the place to explain how to get provider credentials and how to set a proxy or certificate.